A 400 error from Amazon Bedrock after adding caching to a Claude Fable 5.2 or Claude Mythos 5.2 request can come from using the automatic form of prompt caching. Both models run only on the `bedrock-runtime` endpoint, where prompts have to be cached with explicit breakpoints that the developer sets. The fix is to switch to those breakpoints and remove the field that this endpoint rejects, which is `cache_control` at the top level of the request.